**Wrapping a prompt string for Claude on Bedrock**

A system prompt usually starts out as a plain Python string that describes Claude's role. Before it goes to Claude on Amazon Bedrock, that string is placed under a `"text"` key in a dictionary, and the dictionary is placed in a list. A helper that collects request arguments in `params` does the wrapping in one line, where `system` is the string:

```python
params["system"] = [{"text": system}]
```

This list of dictionaries with `"text"` keys is the shape required by the `system` parameter of the `converse` call.